`mcp.propper.ai` is the address reached by the connector that comes with one of the Claude marketplace's plugins. The plugin in question creates, sends and tracks agreements for e-signature, and it bundles this connector together with skills such as agreement-starter-pack and agreement-workflows. Both the connector and the plugin that contains it carry the name Propper.